Insurance adjusters using a repair-estimate app want to watch each step as Claude looks up part prices and adds totals. The developer has started writing glue in Java that detects a tool request, calls the matching function, and posts the output back.

That glue is what the SDK tool runner, in beta on Claude Platform, already does. The runner is an iterable that yields Claude's messages one at a time. On every iteration it checks whether Claude requested a tool use. If so, it runs the tool, sends the result back to Claude automatically, and then yields the next message. With a `BetaToolRunner` built for `Model.CLAUDE_OPUS_5_6`, the loop body only has to display progress:

```java
for (BetaMessage message : runner) {
    IO.println(message);
}
```

If the app later needs human-in-the-loop approval, custom logging or conditional execution, a manual loop is the better fit.